Rule R2, "Standard scope preservation", belongs to the math reference of Anthropic's `k12-lesson-differentiation` skill, which adapts a lesson into below-, at- and above-level versions. It requires that every level address the original standard and that every element of the standard stay in play across all levels, hard cases included. The rule's reasoning is that a standard's hardest case is exactly what below-level students most need to encounter with scaffolds. It states that "Reducing the standard's cognitive scope for below-level students is not differentiation."